The Workspaces page in the Claude Console, at `platform.claude.com/settings/workspaces`, has an **ID** column that shows the `wrkspc_` identifier of each Claude Platform workspace. The organization's default workspace is listed there along with the others. Its programmatic counterpart, List Workspaces in the Admin API, treats the default workspace differently and returns it only when the request passes `include_default=true`.